`mcpFileUploadsEnabled`, a managed configuration key that is off by default in Claude Desktop on 3P, also covers two Google servers in `managedMcpServers` from version 20.10192.0 onward. Through Google's Gmail server, Claude can attach files to emails and drafts, up to 10 MB for each file and 23 MB for each email. Through Google's Drive server, Claude can upload files of about 7 MB each. Where the key is already `true`, Claude gains these abilities as soon as a device updates. The key doesn't work in a HIPAA-ready organization on the Enterprise Admin Console or in Code sessions on an SSH host.